**Can my Managed Agents agent edit an uploaded spreadsheet in place and hand it back?**

*I'm new to Claude Managed Agents and not sure how files move in and out.*

Not in place. Files uploaded with the Files API can be mounted in the session's sandbox as session resources, but they appear read-only, under `/mnt/session/uploads`. The agent can read the spreadsheet there and write a revised version to `/mnt/session/outputs/`, and files written to that directory can be downloaded with the Files API.

Mounting is one of two ways to supply input. The other is to reference the upload's `file_id` in an `image` or `document` block of a `user.message` event.